**If I give the Claude Platform my own encryption key, who handles rotating it or pulling it back, and can I see when it's used?**

You do, from your own key management service (KMS). Under customer-managed encryption keys (CMEK) on the Claude Platform, the key lives in your AWS KMS or Google Cloud KMS, and that is where rotation and revocation happen. For visibility, your KMS can log key operations. Before revoking a key, read Anthropic's CMEK docs, because they explain what revoking a key covers, and Anthropic's changelog announcement of CMEK points to those docs for that detail.